**How a modified lockfile halts the runner**

Changing a lockfile that sits beside the eval scaffold's runner, or in the directory the runner is started from, produces exit code 2 on the next run of a Claude-powered app's eval in `/claude-api hillclimb`. Editing the runner or a file named in `_state.json.harness_paths` has the same effect. All of these feed one hash, which no longer equals the value saved the last time `--approve-harness` was used. This comparison is called the harness-integrity gate.